On Friday evening, a video-captioning agent asks for sign-off on two commands, and the reviewer has already gone home. The developer wonders whether the session will give up on its own, and whether the half-finished caption files will still be there on Monday.

In Claude Managed Agents on Amazon Bedrock (beta), a session with a tool call awaiting approval waits with no time limit. The wait ends when the client responds to the confirmation request or interrupts the session. For the two pending commands, the client sends two requests, because each confirmation goes in its own request.

The files are less durable than the wait. On Amazon Bedrock AgentCore Runtime, each session has its own container, and a long wait can outlast that container and the files in it. The captioning service should therefore get approvals answered promptly.